A developer who has already run `ant auth login`, or who has `ANTHROPIC_API_KEY` or `ANTHROPIC_AUTH_TOKEN` set in the environment, does not need to pass credentials in TypeScript code for Claude Managed Agents. An argument-free constructor picks them up, which avoids hardcoding a key. Supplying `{ apiKey: "your-api-key" }` makes sense only when one particular key has to be injected. The constructor is `new Anthropic()`, imported with `import Anthropic from "@anthropic-ai/sdk";` after running `npm install @anthropic-ai/sdk`.